Several full Claude Code sessions running at the same time can bring a user to usage limits sooner. Usage can be checked for a specific project, and the model and effort levels can be chosen both for the worker threads and for the coordinator chat that directs them. Anthropic gives this caution about redesigned Claude projects, where multiple threads can run at once and every thread counts as a complete session.